**Q: After each Claude Managed Agents run, my app needs to enumerate the spreadsheets and charts the agent generated. Must I track the filenames myself?**

You can ask the platform for the list instead. Artifacts that a session produces land in the directory `/mnt/session/outputs/`. To list them from your application, call `files.list` and pass the session's ID as `scope_id`:

```
files.list({scope_id: session.id, ...})
```

Here `session` is the session you created for the run (each run in Claude Managed Agents is one session), and `...` stands for any other arguments you pass. The two details to get exact are the path, `/mnt/session/outputs/`, and the parameter name, `scope_id`.